Making open-source projects resistant to whole classes of attack, through more ambitious security approaches, is one of three aims Anthropic set in August 2026 for a grant program paid in Claude credits. Alongside it are fixing live vulnerabilities in widely used open-source projects and building automation for scanning and patching that other projects can replicate. Those three focus areas define the grants of Anthropic's Defender Advantage Fund (0xDAF).